**I'm filing a support case about a request that went through our Claude apps gateway. Which IDs can I use to trace it?**

Claude Code 2.1.295 (October 8, 2026) added two. First, the gateway's `inference` audit event gained `upstream_request_id`, which holds the request ID issued by Amazon Bedrock, the Anthropic API or whichever other upstream handled the call. That is the one meant for support cases. Second, the gateway's successful inference responses gained a `request-id` header, which makes `request_id` in Claude Code telemetry match the gateway's audit log. For a successful request, take `request_id` from telemetry, find the matching audit entry, and read `upstream_request_id` from it.